A DevOps engineer wrote a nightly job that fetches the Claude Desktop offline installer for Apple silicon Macs, and the job keeps ending with HTTP 403. The host name is the likely cause: `claude.ai` can answer a script's request with HTTP 403.

For scripted requests to any Claude Desktop offline installer download URL, she should replace `claude.ai` with `api.anthropic.com` and leave the rest unchanged. So

`https://claude.ai/api/desktop/darwin/arm64/offline/latest/redirect`

becomes

`https://api.anthropic.com/api/desktop/darwin/arm64/offline/latest/redirect`

The same swap applies to the Windows, Intel macOS and Linux URLs, and to scripts that only read the version number from the redirect's `Location` header without downloading the installer.